Kenji, a backend developer, goes to write up an odd result from a coding session and finds that the feedback option he used last month has vanished. The slash command for it is gone too, so he files a help-desk ticket about a broken install.

Nothing is broken. His administrator set `disableNonessentialTelemetry` to `true` in Claude Desktop on third-party (3P). That key stops product analytics from leaving the device, and in Claude Desktop 20.3155.0 or later it also removes **Send feedback** and the `/feedback` command from Code sessions, the app's Claude Code sessions.

Kenji should also know what the feature does when it is present. **Send feedback** saves a report as a file. Despite its name, it doesn't send that report to Anthropic.